**Looking things up in Sentry from Claude**

Finding organizations, teams, projects, issues, releases, tags, errors, transactions and DSNs in Sentry is covered by one lookup tool each: `find_organizations`, `find_teams`, `find_projects`, `find_issues`, `find_releases`, `find_tags`, `find_errors`, `find_transactions` and `find_dsns`. For issue details there is `get_issue_details`, for event attachments there is `get_event_attachment`, and a tool named `whoami` is also included. Claude gets all of them through the Sentry connector in the Claude marketplace.